**Three odd things our sandbox does: which ones are at risk?**

*I inherited a Managed Agents setup with `limited` networking and `api.anthropic.com` allowed. Inside the cloud sandbox it (1) runs a self-hosted worker, (2) redeems a fallback credit, and (3) uses a token from a different Claude organization. Which should I worry about?*

All three. Each is a case where the Claude API restrictions on limited sandboxes matter in Managed Agents (beta): running a self-hosted worker inside the sandbox, redeeming a fallback credit from sandbox code, and using another organization's key or token there. Locate the Claude API calls behind each item and move the affected ones out, before December 14, 2026. For the third item, don't substitute an API key or access token from the session's organization.